**`claude_code_key_creator_not_member` and `organization_on_hold`**

`claude_code_key_creator_not_member` and `organization_on_hold` are the two specific error codes that the Claude API's List Models endpoint (`GET /v1/models`) can return. Each comes with HTTP status 400, and each appears in the response body as the value of `error.details.error_code`. They are not the only possible failures of the call, because List Models, like any method in the Claude API, can also return the general HTTP errors.